Alerts for new files are something a customer has to configure for themselves when they keep their own Amazon S3 or Google Cloud Storage bucket under Enterprise Frontier Safeguards on Claude Platform, because Anthropic doesn't notify them. Replying is also their job: they answer with a response file (on Google Cloud Storage, in their own folders), and the company that carries their traffic can't do it for them. What they are watching for and replying to is a Safety Case.